**Adding GitHub in the Claude Desktop in-app configuration window**

The in-app configuration window of Claude Desktop on third-party inference can add the local GitHub connector through a form:

1. Open **Connectors** and select **Add server**.
2. Choose **GitHub** under **Built-in servers**.
3. Enter the client ID if you registered an app.
4. Select **Test this connection** to confirm that the bundled server starts and lists its tools.
5. Select **Save Changes**.

The form has fields for client ID, GitHub Enterprise Server URL, toolsets and read-only. A non-default `scope` has to be set through exported JSON or a device-management tool.